Before an MCP (Model Context Protocol) client asks a server to list a skill directory with `resources/directory/read`, it has to check whether the server opted in. Supporting the Skills Extension alone is not enough: a server that declares `"io.modelcontextprotocol/skills": {}` has no optional features, and calling the method there is forbidden (MUST NOT). Under SEP-2640, the Final Skills Extension proposal created 2026-04-23, the opt-in sits inside that extension's object under `capabilities.extensions`. It is the boolean `directoryRead`, which is `false` unless the server declares `directoryRead: true`.